**How does an MCP server show up on an agent object from Amazon Bedrock? I was hunting for a URL field in the sample archive response.**

The sample entry has no URL. In Anthropic's example response for the beta Archive Agent endpoint for Claude Managed Agents on Amazon Bedrock, the `mcp_servers` list, which holds the agent's MCP (Model Context Protocol) servers, contains an entry of type `aws_agentcore_gateway`:

```json
{
  "gateway_arn": "arn:aws:bedrock-agentcore:us-east-1:111122223333:gateway/example-gateway-a1b2c3d4e5",
  "name": "example-mcp",
  "type": "aws_agentcore_gateway"
}
```

The gateway is identified by `gateway_arn`, its Amazon Resource Name, and the entry also has a `name`. That name, `example-mcp`, matches the `mcp_server_name` on the `mcp_toolset` entry in the same agent's `tools` list.